**Q: Repro format for bugs in the customer-escalation brief (Anthropic's customer-support plugin)?**

Numbered steps come first, followed by the expected result, the actual result and details of the environment. The escalation brief template in the customer-escalation skill, which packages support issues for engineering, product, or leadership, shows it this way:

```
### Reproduction Steps
[If applicable — follow the format below]
1. [Step]
2. [Step]
3. [Step]
Expected: [X]
Actual: [Y]
Environment: [Details]
```

The format applies to bugs. The template marks it "If applicable," and the skill's workflow tells Claude to document reproduction steps, with environment details and evidence, if the issue is a bug.